**Comparison: omitly-pre-send and omitly-redaction in the Omitly plugin**

Omitly is a Claude marketplace plugin (claude.com/marketplace/plugins/omitly) whose listing presents it as a free set of on-device PDF tools for Claude. With it, a user can find sensitive content in a PDF, check whether a redacted PDF still exposes sensitive text, and merge, split, extract and edit pages. Omitly runs on the user's computer, and the listing says that the user's PDFs never leave their machine.

Two of the items it includes, omitly-pre-send and omitly-redaction, both apply before a PDF goes out, and the listing describes them differently.

| | omitly-pre-send | omitly-redaction |
|---|---|---|
| Stated role | The last step before a PDF leaves the firm | A check for sensitive content that is still exposed or recoverable |
| Timing | When the user is about to send, serve, produce, file, share or send for signature | Before the PDF leaves the machine |
| Files named | One or more PDFs, local or attached | A local PDF, or a PDF that was already "redacted" |
| Examples given | A data-subject access response | Black boxes, black bars, redaction done in Preview or Acrobat |

The description of omitly-pre-send centers on an action that the user is about to take, such as filing a document or sending it for signature. For omitly-redaction the focus is the state of the document, meaning whether sensitive content can still be seen or recovered. The listing puts the word "redacted" in quotation marks when it says that omitly-redaction can re-check such a file.